**Order of steps in the ticket-deflector refund example?**

In the refund-request example for the ticket-deflector skill, part of Anthropic's Small Business plugin, the business owner forwards the customer's email and the work then runs in this order:

1. Look up the transaction in PayPal.
2. Look up the customer's contact in HubSpot.
3. Draft a reply and present it to the owner for review.
4. Get the owner's approval of the draft.
5. Ask separately for approval to issue the refund.
6. Send the reply via Gmail and log a note in HubSpot.
7. Finish with a short report to the owner.

Both lookups come before any drafting, and the reply goes out after the refund step.